**`ant apply`: the recommended way to provision agents and environments**

`ant apply` belongs to the Anthropic CLI, `ant`. It takes agent and environment definitions kept as version-controlled files and syncs them to Claude Managed Agents. This route is recommended over creating those resources in code. SDK calls such as Ruby's `client.beta.agents.create` and `client.beta.environments.create` remain available, and they are meant for cases where resources must be provisioned programmatically. Either way, application code goes on to start sessions with the stored agent ID.